**`CodeExecutionTool20260120Param` in programmatic tool calling (Go)**

`anthropic.CodeExecutionTool20260120Param` is the code execution tool that accompanies programmatic tool calling in the Anthropic Go SDK. When a custom tool sets `AllowedCallers`, the `ToolParam` field for that feature, this code execution tool is declared beside it in the request's `Tools` slice. The entry uses the `OfCodeExecutionTool20260120` member of `anthropic.ToolUnionParam` with an empty struct.

```go
{OfCodeExecutionTool20260120: &anthropic.CodeExecutionTool20260120Param{}},
```